Andy Fang, co-founder and CTO of DoorDash, advised new grads to stay curious and play around with AI tools. Answering Boris Cherny's closing question on Office Hours, he noted that new grads were picking this up quickly. What excites DoorDash about new-grad talent, he said, is people who have grown up with this way of working and can surprise the company with ways of using technology it did not previously think possible.